**`claude -p` sessions and the inbox socket in Claude Code**

A `claude -p` session is Claude Code's non-interactive mode, and it takes part in cross-session messaging, the feature that lets Claude pass text between your sessions. Claude Code binds an inbox socket for it just as for an interactive session, so a long-running `-p` worker shows up in the agent listing and can receive messages. Bare mode is the exception: a session started that way gets no socket, receives nothing, and is left out of the list. Cross-session messaging requires v2.1.224 or later on macOS and Linux, and v2.1.234 or later on native Windows.